**Retrieve a Credential and Update a Credential**

Retrieve a Credential and Update a Credential are operations in the Claude API's beta Vaults API that act on a single credential inside a vault. They share one path, which carries two placeholders: `{vault_id}` for the vault and `{credential_id}` for the credential. Retrieval uses GET, and the update uses POST.

```
GET /v1/vaults/{vault_id}/credentials/{credential_id}
POST /v1/vaults/{vault_id}/credentials/{credential_id}
```